**Re-running a Claude Code skill on a schedule**

To have a skill execute again and again during a Claude Code session, first check that Claude is permitted to invoke that skill by itself, because a scheduled fire runs no other kind. If it qualifies, write the skill where the prompt would normally go. For instance, repeating a pull request review skill at a `20m` interval looks like `/loop 20m /review-pr 1234`. The command that accepts a skill as its prompt this way is `/loop`.